**Q: One of our Enterprise roles has `capability_access_all`. So that role gets literally everything, models included, right?**

Not quite. In the Claude API's RBAC Roles API (beta, Claude Enterprise organizations only), `capability_access_all` is a blanket action on an `organization` resource that grants product-feature entitlements, and it has two limits. First, it leaves out one product-feature entitlement, `inference_hooks_inspection`. A role holds that one only when it has a permission row of its own for it, so look for that row separately in the List RBAC Role Permissions results. Second, it grants no model-access entitlements at all. Every other product-feature entitlement, for example `chat`, is covered by the blanket row.